If Claude loses access to a service in a Slack channel after a Claude Tag channel manager removed something from the channel's bundle, the manager may be unable to undo it. Deleting is permitted for this Enterprise plan role, including deleting what an Owner put there, but for one class of credential adding, changing and rotating are not. Only an Owner or a Claude Tag admin can restore it. That class covers mutual TLS, AWS or GCP service identity, and IAP, the credentials that use Claude's own identity.